**Keeping parallel tool calls after changing helpers**

A wine importer's catalog agent used to run under `EnvironmentWorker`, where four tool calls could proceed at once. The developer has moved to claiming work separately and assumes that he must now write his own throttle.

He doesn't have to. In self-hosted Claude Managed Agents (beta), the session tool runner, `client.beta.sessions.events.tool_runner()` in Python, takes the same `max_concurrent_calls` option as `EnvironmentWorker` (TypeScript: `maxConcurrentCalls`; Go: `MaxConcurrentCalls`). It sets how many tool calls of a session can run at the same time.

The default is 1. Above that, calls from different session threads run concurrently, so tools must be safe to call that way. One thread's calls still run one at a time, except in a session with async tools. There, only calls to the same built-in tool are serialized, and `write` and `edit` count as one tool. `None` (TypeScript: `null`; Go: `-1`) removes the limit.